**Owner locks and queued sessions in Claude Code self-hosted environments**

The owner lock on a Claude Code self-hosted runner can leave sessions sitting in the queue. If every online runner is locked to a different owner, none of them picks the session up. Add replicas, or wait for an existing runner to drain and restart. In an environment that uses on-demand runners, check the orchestrator instead. Self-hosted environments run cloud sessions on runners inside your network and are in public beta on Team and Enterprise plans.